Every week, an online furniture store rewrites its product descriptions with Claude Opus 4.6. The developer who owns the job loops through the catalog one live request at a time, and finance has asked him what it costs and whether it could cost less.

Claude Opus 4.6 is priced at $5 per million input tokens and $25 per million output tokens. Suppose a weekly run reads 10 million tokens and writes 2 million: that is $50 for input plus $50 for output, or $100.

Since no shopper is waiting on these rewrites, the Batch API suits the job. Batch API requests get a 50% discount, and it covers both input and output. The same run submitted as a batch would cost $25 for input and $25 for output, $50 in total.